On Monday, Devon, a freelance web designer, sent a client a link to a Claude chat in which a landing page mockup took shape. On Tuesday he kept working in the same chat and typed some rough ideas that he isn't ready to present. Now he wants to know what the client sees when opening Monday's link.

A shared Claude chat is a snapshot. It holds every message sent before the chat was shared, along with any artifacts, so the client can read Monday's exchange and see the mockup if Claude made it as an artifact. Messages sent after sharing stay private by default, which keeps Tuesday's ideas out of view. Devon should keep one exception in mind: if he unshares the chat and shares it again, the snapshot updates and the newer messages become part of it.